Live translation in the Claude mobile apps leaves a record once a session ends. The conversation appears in the user's chats with a name made from the two languages, such as "English and French." The user can share, read, rename, or delete it, but cannot send new messages in it. Live translation, which translates in-person conversations on one shared phone, is in beta on Pro, Max, and Ultra plans, in Claude for iOS (iPhone only) and Claude for Android.